A podcast company summarizes episode transcripts and logs token usage per job. After moving the pipeline to Claude Sonnet 5 (`claude-sonnet-5`), the engineer sees higher token counts for transcripts that have not changed by a word, and suspects that something is duplicating text.

The likelier cause is the tokenizer, the component that splits text into tokens. Claude Sonnet 5 uses a new one that yields approximately 30% more tokens for the same text. That percentage is an approximation: the exact increase depends on the content and on the shape of the workload, so transcripts may land above or below it.

The engineer should treat token figures gathered before the move as out of date. Cost estimates, chunk sizes and usage alerts expressed in tokens are best recalculated from real transcripts run on Claude Sonnet 5, with 30% serving only as a starting estimate.